**Top-level `search_result` blocks: the typical scenarios**

Top-level `search_result` blocks are citable passages written directly into a user message of a Claude Messages API request, as opposed to passages returned by a tool. They suit four situations: content that your search infrastructure fetched ahead of the call, results cached from previous queries, content obtained from external search services, and testing and development. Managed Agents does not accept this placement and takes search results only through tool results.